**Decision rights in the MCP File Uploads Working Group**

The Model Context Protocol (MCP) File Uploads Working Group assigns authority by type of decision. Technical design within scope is settled by working group consensus. Additive spec changes need that consensus and then Core Maintainer approval. Breaking or fundamental spec changes need consensus, Core Maintainer approval and wider review. Expanding the group's scope requires Core Maintainer approval.